**A short list of seat options and an unexpected purchase prompt**

While adding a new engineer to her startup's Claude organization, Mei notices two things. The seat list in the form doesn't show a seat type that a friend at another company mentioned. And when she picks one of the types that is listed, she is asked to buy a seat.

This is how the seat type selector works when an admin adds a member in Organization settings > Members on a Claude Team or Enterprise plan. The selector shows only the seat types that the plan already owns, so a type that Mei's organization doesn't own won't appear there. If every seat of the selected type is already assigned, the admin is prompted to purchase one. The prompt therefore tells Mei that her plan has no unassigned seat of the type she chose.